An operations director wants Claude to follow one company-wide convention, writing dates as year-month-day, in every Slack channel. She told Claude in her private leadership channel, but other channels never picked it up.

Claude Tag, Claude working inside Slack, keeps two kinds of notes. Each channel has its own notes, and there are also workspace notes, such as organization-wide conventions, which Claude reads in every channel in the workspace. Claude can save workspace notes only from a public channel. A private channel reads the workspace notes but can't add to them, and everything Claude saves there goes to that channel's own notes.

Her instruction stayed in the leadership channel's notes. To make it apply across the workspace, she asks Claude from a public channel to save the date convention as a workspace note.